# How to list Claude Tag Bundles with Terraform

These steps use the `anthropic_beta_claude_tag_bundles` data source from the Anthropic Terraform provider. The provider is public beta software, and later development may introduce breaking changes that require configuration updates.

**1. Declare the provider.** Use `anthropics/anthropic`, the only official source address. A provider runs with access to your Anthropic credentials, and one installed from any other address could read them. Running `terraform init` installs it from the Terraform Registry.

```hcl
terraform {
  required_providers {
    anthropic = {
      source = "anthropics/anthropic"
    }
  }
}
```

**2. Add the data source.** Its two arguments, `betas` and `max_items`, are both optional, so an empty block is enough.

```hcl
data "anthropic_beta_claude_tag_bundles" "all" {}
```

**3. Decide on a cap.** `max_items` is a Number giving the most items to fetch. Leaving it out fetches everything, and so does setting it to 0.

```hcl
data "anthropic_beta_claude_tag_bundles" "capped" {
  max_items = 10
}
```

**4. Consider beta headers.** The data source always sends `experimental-claude-tag-2026-10-21` in the `anthropic-beta` header, so that value does not need to be listed. The `betas` argument, a List of String, supplies extra values. They go out alongside the always-sent value and alongside any `betas` set on the provider itself.

**5. Read the result.** The Bundles come back in `items`, a read-only Attributes List.

```hcl
output "bundles" {
  value = data.anthropic_beta_claude_tag_bundles.all.items
}
```